**Go/no-go review before switching off tokenless billing**

*Change:* turn on **Disable operator-only tokenless authentication** (`disable_operator_only_auth` in the API) for an app that uses Linked billing, a Claude Platform OAuth beta feature. Today the operator service account can bill linked customers without their OAuth access tokens. After the change, only a customer's own token can bill that customer, and every customer's requests depend on refreshes.

**What the Claude Console verifies.** It looks at three things: the app has `billing:attribution`, it has `offline_access`, and it has a default workspace. Passing these says nothing about your token store.

**Gates that you verify yourself**

| Gate | Go when |
| --- | --- |
| Traffic | All customers' requests already use their own access tokens |
| Token store | It holds a refresh token for each linked customer |
| Live requests | Calls with those access tokens succeed |

A missing refresh token is a no-go. With the setting on, a customer whose refresh token you lose can't be billed until they link again.

**Two extra checks on token limits**

1. Use one customer's token in a request that names another of your user profiles. The expected result is `400 invalid_request_error`.
2. Refresh, keep the earlier access token, and send it a few minutes later. The expected result is `401 authentication_error`.

**Risk to accept.** Anything that halts refreshes, such as switching off **Offline access** or clearing the default workspace, fails every customer's requests as their tokens expire. Agree on who may touch those settings.

**Execution.** Open the app's **Client authentication** tab in the Console, find the setting under the operator service account, turn it on and confirm in the dialog box. To roll back to the default, turn that setting off.